Sixty-four characters for the `name` and 1024 for the `description` are the default length limits that a self-hosted Claude Managed Agents server places on a `SKILL.md` file. An operator with longer skill names can lift the first limit as far as `255` through `skills.max_name_chars` (`CMA_SKILLS__MAX_NAME_CHARS`). The description limit is adjusted through `skills.max_description_chars` (`CMA_SKILLS__MAX_DESCRIPTION_CHARS`).